**Immediate sign-out when no Intune policy applies**

Being signed out right after signing in is what happens to an employee whom no Intune app-protection policy covers in the managed Claude iOS app. To prevent this cause, the admin creates the policy ahead of the first sign-in, adds the app to it, and assigns it to every person who will use the app. This is a setup requirement of Claude for Intune, which Enterprise plan organizations use with Microsoft Intune.